User profile ID checking depends on the platform through which you use Claude. The ID attributes a request to one of your end customers, and some platforms check it on every request. Amazon Bedrock and Claude Models on Google Cloud (Google managed) work differently: each can return a successful response without confirming that the ID matches one of your user profiles. They do reject a malformed ID with a `400`, which on Bedrock applies to the requests that can carry a user profile ID.